**Do I have to group by a field before I can filter on it in Claude's Usage and Cost Analytics API?**

No. Filters in this beta API work with or without grouping, and most dimensions you can group by have a matching list filter. This Python SDK call narrows to one workspace without any `group_by`, so it returns one total for that workspace:

```python
import anthropic

client = anthropic.Anthropic()

rows = client.beta.organization.analytics.usage.list(
    starting_at="2026-09-01T00:00:00Z",
    ending_at="2026-09-08T00:00:00Z",
    workspace_ids=["wrkspc_01JwQvzr7rXLA5AGx3HKfFUJ"],
)
```

Be careful with hand-typed model names. A misspelled model name in a filter matches nothing, and the API returns no error to point out the typo. If a model filter finds nothing where you expected traffic, check the spelling before concluding that the model went unused.